**Deciding whether to turn retention on or hold back**

The choice depends on whether 30-day data retention is acceptable to you. If it is, the instructions on the model's card in AWS's Anthropic model cards turn it on, and that resolves Amazon Bedrock's rejection of Claude Opus 5.6 requests from an account with retention off and no zero data retention confirmation. If you need zero data retention, wait for the AWS or Anthropic account team to confirm your account, and in the meantime keep running Claude Opus 5.5.